**Worked example: one Managed Agents session, from rapid messages to a redirect**

A developer drives a Claude Managed Agents session from TypeScript with the SDK's beta sessions API.

**Rapid messages.** The client opens the event stream, then sends "Summarize the README", "Actually also check the CONTRIBUTING guide" and "And compare the two" back to back. It checks no status first, since `client.beta.sessions.events.send()` accepts events at any time apart from two states: a call waiting on the client, and a budget pause. On the stream, the agent handles the three messages as a coherent turn.

**A rejected message.** Later the agent calls a custom tool and the session reports `stop_reason: requires_action`. A `user.message` sent now returns a 400, because only settle events such as `user.custom_tool_result` are accepted. The same 400 would occur at `budget_reached`. With async tools, a session waiting on the client usually accepts the message.

**A dropped connection.** The client reconnects and reads the event history, which lists three tool calls. One has a result. The client's own record shows that it started the second. It starts neither again and answers only the third.

**A change of plan.** While the agent works, the user types "nevermind":

```ts
await client.beta.sessions.events.send(sessionId, {
  events: [{ type: 'user.interrupt' }],
});
```

The client notes that it interrupted, because the turn will close with a plain `end_turn`. It then sends a `user.message` with the new task.